**Timeline: the fictional INC-2026 incident thread in oncall-kit**

Anthropic's `oncall-kit` repository on GitHub contains a file at `test-fixtures/corpus/threads/INC-2026.md`. Its heading reads "INC-2026 — 2026-06-12 (FICTIONAL — test fixture)", so the incident it describes is made up and did not happen. The thread has two participants, an automated account named alerts-bot and a responder named Priya Shah. It runs in this order:

1. **Alert.** At 22:45 on 2026-06-12, alerts-bot posts that `runner-capacity` is firing and points readers to the #ci-alerts channel.
2. **Acknowledgement.** Priya Shah replies "on it." on the same date.
3. **First checks.** Shah lists `runner.available` by pool, the autoscaler logs, and one command marked read-only:

   ```
   kubectl get nodes | grep NotReady
   ```

4. **Version check.** Shah compares node image and driver versions against the last known good ones.
5. **Root cause.** The finding is written as "autoscaler stuck again (cloud API errors)."
6. **Fix.** The remedy is recorded as "restart; added retry."
7. **Resolution.** In a message stamped +24m, Shah reports that metrics are back to baseline and resolves the incident.

The short thread therefore covers a whole incident, from the alert through investigation, cause and fix to closure. The repository that holds it is the On-Call Kit, which puts Claude in a team's incident channel. Its README describes the kit as a reference implementation that is not maintained and does not accept contributions. The fixture carries a 2026 Anthropic PBC copyright notice and the Apache-2.0 license identifier.